An owner whose business snapshot has no Watch List section may find the note "Gmail unavailable" in the appendix. That is the intended result of a failed Gmail call: Claude is directed to drop the section quietly so that no error interrupts the report partway through. The rule exists because Gmail auth is described as intermittently flaky by business-pulse, the skill in Anthropic's small-business plugin that produces the snapshot.